**Existing workspace data and your own key**

Data that a Claude Platform workspace already contains remains under Anthropic's key even after an organization attaches a key of its own. For that reason, a freshly created workspace is preferable to one that has been in use. Whichever you pick, it has to be a workspace that retains data, which is a prerequisite for attaching a customer-managed encryption key (CMEK) with the Admin API.